**Checking for a crowded trade, measuring what works**

How many analysts cover a stock, how much short interest it carries and what its ownership data show are the checks for steering clear of a crowded trade. A separate habit answers another question, namely which screens and approaches yield the best ideas: recording hit rates as time passes. Anthropic includes both pieces of advice among the important notes of its idea-generation skill in anthropics/financial-services.